**Q: New here! I tried adding an MCP server in Claude Code on my work laptop and got something about "exclusive control." Did I break my install?**

Nothing is broken. Your organization has deployed `managed-mcp.json`, a file that fixes which MCP servers Claude Code uses. While it is present, `claude mcp add` fails with this message:

```
Cannot add MCP server: enterprise MCP configuration is active and has exclusive control over MCP servers
```

If the file had taken effect while you already had a terminal session open, you would have seen a notice starting with `Your organization now manages MCP servers on this computer`. The file is delivered with administrator privileges, so your administrator is the person to ask about the server you need.